A judge does not trust a brief that passes over the obvious response to its position. On that reasoning, an argument section should confront the opposing side's best counterargument instead of avoiding it. This is the reasoning and the instruction that Anthropic's brief-section-drafter skill gives Claude. The skill belongs to the litigation-legal plugin in the claude-for-legal repository and drafts brief sections that a partner then edits.